Monday morning brings a run of tickets to a help desk analyst: developers can't sign in through the Claude apps gateway. The gateway was restarted over the weekend and is running, so he assumes that its configuration must be fine.

A running process doesn't rule out a certificate problem. This gateway uses certificate client authentication (`oidc.token_endpoint_auth_method: private_key_jwt`, Claude Code v2.1.284 or later on the gateway server), where it proves its identity to the identity provider with a certificate. If that certificate has expired or isn't valid yet, the gateway still starts. It logs a warning that sign-ins and refreshes will fail until the certificate is replaced.

The analyst asks the administrator to check the boot log for that warning and for the expiry date on the `oidc: client authentication private_key_jwt` line. The fix is a replacement certificate plus a restart, since the gateway reads the files once at boot.